One price list, two tool results: that is how a download commonly looks with the browser use tool (`browser_toolset_20260801`) on the Claude API. Claude clicks `ref_8`, the "Download price list (CSV)" link, and the click's result reports this in the `state_changes` array of its `browser_state` block, using the post-redirect address:

```json
{
  "type": "download_started",
  "download_id": "dl-1",
  "url": "https://example.com/pricing/price-list.csv"
}
```

If the file finishes while Claude's later `screenshot` runs, the application returns the image, short text like `Screenshot captured.`, and another `browser_state` block. The entry there reuses `"dl-1"` and has the type `download_completed`.